An outage in an external service can be reported to Claude in plain terms by a C# tool. Surround the outbound call in the tool's `Run` delegate with try/catch, record the failure in the catch block if you want to inspect it first, and throw a new exception carrying the message you chose. In the Claude API's C# tool runner, which is in beta and has no hook for viewing results before sending, that exception type is `BetaToolError`. `FetchExchangeRate` is application code.

```csharp
Run = async (toolUse, cancellationToken) =>
{
    try
    {
        return await FetchExchangeRate(
            toolUse.Input["currency"].GetString()!,
            cancellationToken
        );
    }
    catch (HttpRequestException ex)
    {
        Console.WriteLine(ex);
        throw new BetaToolError($"Rate service unavailable: {ex.Message}");
    }
},
```